**A chess trainer aimed at one section of a big site**

Opening theory sits under `/openings` on a large chess portal, next to forums and a store. The developer of an opening trainer wants searches to stay in that section and first tries `example.com/openings#sicilian`, which is rejected.

Claude Managed Agents (beta header `managed-agents-2026-04-01`) lets a domain in a `web_search` list carry a path suffix, as in `example.com/blog`. The path cannot contain spaces, `?`, `#`, or any of `$ , | ^ !`, so the fragment has to go. A `web_fetch` domain takes no path at all.

```python
configs = [
    {"name": "web_search", "allowed_domains": ["example.com/openings"]},
    {"name": "web_fetch", "allowed_domains": ["example.com"]},
]
```

Plain hostnames remain the preferred choice for `web_search` too, because the search provider matches path suffixes as URL patterns rather than as strict host rules. If the portal serves the section from its own subdomain, list that host instead.